Four teammates at a travel agency keep a shared spreadsheet of who created or edited each pipeline sign-in rule and when. Half of the rows are blank.

Their edits go through the Claude API's Update Federation Rule endpoint, whose `FederationRule` response already pairs each lifecycle timestamp with an actor ID: `created_at` with `created_by_actor_id`, `updated_at` with `updated_by_actor_id`, and `archived_at` with `archived_by_actor_id`. An excerpt of the example response, with placeholder actor IDs:

```json
{
  "created_at": "2024-10-30T23:58:27.427722Z",
  "created_by_actor_id": "created_by_actor_id",
  "updated_at": "2024-10-30T23:58:27.427722Z",
  "updated_by_actor_id": "updated_by_actor_id"
}
```

A script can copy these values from each 200 response into the team's log. Archived rules cannot be updated: the request returns 400, and a new rule must be created. The endpoint needs an OAuth access token with the `org:admin` scope and does not accept Admin API keys.